A team starting a new Model Context Protocol (MCP) implementation may find a feature that the specification still describes but has scheduled for removal, with a documented migration path. The team should not adopt it, and projects already using it should move off it ahead of the earliest removal date. Features in this position hold the state that MCP names Deprecated.